Mei-Ling, a lab manager, has a page of notes on how to write up an equipment calibration report. She wants her AI agent to follow those notes, and she wonders what else has to go in the file besides the steps themselves.

In the Agent Skills format, which extends AI agents with specialized knowledge and workflows, the notes belong in a skill's `SKILL.md` file. That file carries two things. The first is metadata, which must include at minimum a `name` and a `description`. The second is the instructions telling the agent how to perform a specific task.

Mei-Ling names her skill `calibration-report`, describes it as writing up equipment calibration reports, and adds her steps as the instructions. The `description` matters in practice, because an agent reads the full instructions when a task matches it.